The launch checklist for a theater's seat-upgrade assistant has one unticked line: prove that real Claude traffic reaches the monitoring platform. The developer has already added a telemetry destination, the setting that tells the Claude API where to send OpenTelemetry spans.

First he generates activity in a workspace that the destination covers. Any of these works: a Messages API request from playground in the Claude Console, a Messages API request from the application, or a Claude Managed Agents session started in that workspace.

Then he opens `https://platform.claude.com/settings/opentelemetry` and reads the **Delivery** column for the destination. **Healthy** confirms that delivery works, though the status can take about a minute to appear. If the column shows **Failing**, he hovers over it to see the last error.